**Handoff memo: platform team to the owners of the new `reports` namespace**

Your Python service will call the Claude API through Workload Identity Federation (WIF). With WIF, the pod's projected Kubernetes service account token is exchanged for an Anthropic access token.

**What we created.** Your namespace has its own federation rule (the conditions a token must meet) and its own Anthropic service account. We did not stretch the rule that serves the `inference` namespace to include you, because each namespace should get a distinct rule and service account.

**What your pod spec needs.** Our rule requires the audience `https://api.anthropic.com`. Repeat that exact value in the token projection. Having it in both places is what makes Anthropic turn away the cluster's default-audience tokens.

```yaml
- serviceAccountToken:
    audience: https://api.anthropic.com
    expirationSeconds: 600
    path: token
```

Then set five environment variables. `ANTHROPIC_IDENTITY_TOKEN_FILE` points at the mounted token. `ANTHROPIC_FEDERATION_RULE_ID`, `ANTHROPIC_ORGANIZATION_ID`, `ANTHROPIC_SERVICE_ACCOUNT_ID` and `ANTHROPIC_WORKSPACE_ID` take the IDs we will send you. The workspace variable is required when a rule covers multiple workspaces.

**What your code needs.** No credential goes into the client constructor, because the Anthropic Python SDK picks those variables up from the pod's environment.

```python
import anthropic

client = anthropic.Anthropic()

message = client.messages.create(
    model="claude-opus-5-6",
    max_tokens=1024,
    messages=[{"role": "user", "content": "Hello, Claude"}],
)
print(next(block.text for block in message.content if block.type == "text"))
```

The last line walks through the content blocks in the reply from `claude-opus-5-6` and prints the first one whose type is `text`.